**Are idle buckets checked too, or only the ones in use?**

*We have several customer-owned buckets registered for Enterprise Frontier Safeguards, and I'm curious which ones Anthropic actually looks at.*

For Enterprise Frontier Safeguards (EFS), a beta feature, Anthropic checks a bucket before a workspace first uses it. The once-a-day check then covers two groups: buckets that a workspace uses, and buckets that show as **Draining**, meaning no workspace uses them now but one did.

A daily check doesn't always produce an answer. When it is inconclusive, the bucket's status and its last-checked time both stay unchanged, and that holds even if the bucket has stopped working. An unchanged status is therefore not evidence that the bucket still works.